`insights` is a component of the Verity by Codacy plugin with two jobs. It reports project quality metrics from accumulated run data, and it manages evolution suggestions for the Standard, which is chosen at setup either by using the team's or by writing project rules from a repo profile. It is meant for when the user asks for quality trends or metrics, or asks whether the Standard should change.